**A conversation between two engineers about Claude role prompts**

Priya had written a system prompt for an internal assistant and asked Tom why he wanted more. He answered that she had used one of the two techniques for keeping Claude in character. Her system prompt established role and personality, which covers who the assistant is. The second technique, a list of scenarios with expected responses, shows how that character deals with particular situations.

She asked what such a list looks like. Tom pulled up AcmeBot, Anthropic's example in which Claude acts as the enterprise chatbot of AcmeTechCo. The list there begins with "As AcmeBot, you should handle situations along these guidelines:", a line that repeats the persona's name. Below it, every entry states a condition starting with "If" and then quotes a sample reply.

Priya noticed some overlap. The example already has the rule "If unsure, ask for clarification before proceeding", so why also include an entry for an unclear document? Tom pointed at the quoted reply, "To ensure accuracy, please clarify section 3.2...", and said that the rule states what to do while the entry shows the words AcmeBot would use to do it.

The same pairing, he added, appears for company secrets. "Never disclose confidential AcmeTechCo information." is the rule, and the entry for questions about AcmeTechCo IP supplies the response "I cannot disclose TechCo's proprietary information."

Priya went back to her draft and added an entry of her own in that shape:

```text
- If a bug report lacks a version number: "Which release are you running?"
```